After a successful trial, a product manager is preparing to move his team's claims screening into production. He asks whether the combined file of state-sanctioned providers used in the trial can stay as it is.

According to REFERENCE-DATA.md in the fraud-detection skill of Anthropic's `anthropics/healthcare` repository, it should be replaced. The skill gets its state Medicaid exclusion lists from OpenSanctions, which aggregates about 30 state sanction and termination lists into one feed. That feed carries a CC-BY-NC license, which covers non-commercial use. For production, the document says to source the underlying state lists directly, from each state's OIG or Medicaid Integrity page.

To find those pages, he can start from the source index that ProviderTrust maintains, which the document links:

```
https://www.providertrust.com/exclusion-sources/
```